**Is the URL cleaned up before my checker sees it, and does the check run before or after the page loads?**

The check comes first, and the URL arrives untouched. For the browser toolset in the Python and TypeScript SDKs (beta), the SDK invokes your URL policy ahead of your driver's `navigate`, passing the call's context and the URL just as Claude wrote it. Attach it through the constructor of your driver, here `MyBrowser`, a subclass of `BetaAbstractBrowserToolset20260801`, with `backend` as the object that controls the browser:

```python
def url_policy(context: BetaURLContext, url: str) -> None:
    ...

browser = MyBrowser(backend, url_policy=url_policy)
```

```typescript
function urlPolicy(ctx: BetaURLContext, url: string): void {
  // ...
}

const browser = new MyBrowser(backend, { urlPolicy });
```

Neither version returns a value. To refuse a URL, raise or throw `ToolError`.